Ruth runs a nightly script that launches Claude Code on Microsoft Foundry without naming a specific model. It used to halt with an error whenever the usual model was unavailable, and she wants to know what it does now.

Claude Code 2.1.332 changed `--model default`, and a Default pick, to move to an older model when that model isn't available, instead of stopping with an error. In auto mode the move goes only to a model that auto mode accepts.

Foundry has an additional limit. As of 2.1.332, Claude Sonnet 4, Opus 4 and Opus 4.1 count as retired there, so these step-downs stop above them. A pin to one of the three warns that it was retired. Ruth's other script, which is pinned to Opus 4.1, shows that warning.